# Walkthrough: giving Managed Agents their own Terraform configuration

A platform team splits its use of the Anthropic Terraform provider on the Claude API in two, because the resource groups accept different credentials. Organization resources such as workspaces and service accounts take a federation rule with `org:admin` or a login made with `--scope org:admin`, and a workspace-scoped Developer API key works for none of them. Managed Agents resources take a rule with `workspace:developer`, a default-scope login, or a workspace-scoped Developer API key.

**What goes in the agents configuration.** The pieces of Claude Managed Agents that are made once and reused across sessions: agents, environments, vaults with their credentials, skills, memory stores with their memories, and scheduled deployments. They land in whichever workspace the provider acts in.

**The provider block.**

```hcl
provider "anthropic" {
  organization_id = "00000000-0000-0000-0000-000000000000"
  workspace_id    = "wrkspc_00000000000000000000000"
}
```

For most credentials, `workspace_id` is a check: the credential decides the workspace, and a mismatch stops the run. This team's CI holds a service account key scoped to the organization, so the argument does more. Such a key, or an organization-scoped personal key, can manage Managed Agents resources only with `workspace_id` set, and it then acts in that workspace. The setting doesn't open service accounts, workspace service accounts or federation resources to the key, so those stay in the organization configuration.

**Beta headers.** The team adds `anthropic_beta_agent` and `anthropic_beta_environment` without writing any header. Each `beta_` type calls a beta API, and the provider supplies the beta headers required on every call. If an argument later needs an additional header, its name goes in `betas`, on types that offer that argument.